Each memory in a Claude Managed Agents memory store (public beta, persistent across sessions) is one text file. Its `path` addresses it within the store, and its size is limited to 100KB. Many small files are preferred over a few large ones. This Python call creates one such file:

```python
client.beta.memory_stores.memories.create(
    store.id,
    path="/formatting_standards.md",
    content="All reports use GAAP formatting. Dates are ISO-8601...",
)
```